An operations analyst is writing tools that let Claude search and file work orders for a factory. He has the API calls working and now has to decide what each tool should send back.

According to the tool-design reference of the `build-mcp-server` skill (`mcp-server-dev` plugin), Claude reads whatever an MCP tool puts in `content[].text`, so that text should be parseable. The reference gives four practices. Structured data goes back as JSON, using `JSON.stringify(result, null, 2)`. Mutations, meaning calls that change something, return short confirmations such as "Created issue #123". Responses include the IDs Claude will need for follow-up calls. Huge payloads are truncated, and the response says so, as in "Showing 10 of 847 results. Refine the query to narrow down."

His search tool now returns JSON with work-order IDs and a truncation note, and his filing tool confirms with the new order's number.